Marek runs a set of Linux build servers and installs every tool on them by hand. On the morning after developers' laptops updated Claude Desktop, several of them reported that their remote coding sessions on those servers wouldn't start.

The likely cause was a version requirement for SSH hosts, the remote machines that Code sessions connect to over SSH. Claude Desktop v19.56994.1 (2026-12-22) changed the Claude Code version that these hosts need to 2.1.355. The SSH helper stayed the same as in 19.39161.1.

Administrators who install Claude Code on SSH hosts themselves, or serve it from their own mirror, had to add 2.1.355 before computers updated. Until they did, sessions on those hosts might not start. Marek's fix for that release was to install Claude Code 2.1.355 on each server.